`--ops wrapKey unwrapKey` limits a new Azure Key Vault key to wrapping and unwrapping in the command that creates it for Claude's customer-managed encryption keys (CMEK). In the same command, `--kty oct-HSM --size 256` makes it an AES key, which requires a Premium vault, and `--tags` adds your Anthropic organization ID in lowercase.

```bash
az keyvault key create \
  --vault-name <your-vault-name> \
  --name <your-key-name> \
  --kty oct-HSM --size 256 \
  --ops wrapKey unwrapKey \
  --tags anthropic-org-<ORGANIZATION_UUID>=true
```

Choose a name that no other key in the vault uses, since a repeated name adds a version to the existing key.